**Fixed addresses or addresses with blanks: two ways MCP exposes data**

A server may hold one specific item, such as calendar availability for June 2027, which the unchanging URI `calendar://events/2027-06` can name. The Model Context Protocol (MCP) calls this a direct resource. A server may instead answer many similar queries, such as activities for a given city and category. A URI with parameters fits that case: `travel://activities/{city}/{category}` becomes `travel://activities/Barcelona/museums` to get every museum in Barcelona. MCP's name for the parameterized form is resource template. Together they are the two discovery patterns for MCP resources.